**`max_tokens` versus effort**

`max_tokens` is the only hard cap on Claude's token use, according to Lydia Hallie's July 7, 2026 Claude Code article. When hit, it truncates a response mid-stream; she calls it a blunt instrument, mostly relevant to API developers. The effort level shapes token consumption without limiting it, setting how far Claude is willing to go and not how far it must. Hallie finds softer controls more helpful: task budgets, or asking Claude in the prompt to keep it brief. The model is trained to follow these as guidance and looks to conclude its tasks near the limit.